**Don't files on the Claude Files API just vanish after the request that used them? I've never written any cleanup code.**

They don't. Files persist until you delete them or until their optional expiry, which is set at upload with `expires_in_seconds`. To remove one in the Claude Python SDK, pass its ID to `client.files.delete(...)`:

```python
client.files.delete(uploaded.id)

# or with a stored ID
client.files.delete("file_011CNha8iCJcU1wXNR6q4V8w")
```

In the first line, `uploaded` is the object that `client.files.upload(...)` returned. Run the delete once the file is no longer needed, for example after the last question about a document. Deleting is free, and total storage is limited to 1 TB per organization. Use SDK 0.124.0 or later, with no beta header.